After cloning the Agent Battle workshop from anthropics/cwc-workshops, a hobbyist looks in the `bot` folder for the Minecraft server files and the world data. He finds no jar and no world, and wonders whether the clone is incomplete.

Nothing is missing. The `server/` directory does not exist until the first run. The script `server.sh` downloads the Minecraft server and launches it in offline mode, and `server/` is created at that point, holding the jar, the world and `eula.txt`. From inside `bot`, he runs:

```bash
./server.sh &
```

The first run downloads the jar, about 50 MB. The layout then looks like this:

```
bot/
  server.sh
  bot.js
  package.json
  server/         # created on first run (jar, world, eula.txt)
  README.md
```